Suppose you copied your chats and projects from Claude for Government Web onto a new computer, and now you import the zip file from your old computer's Claude Desktop as well, a move your organization has allowed. The two imports can be combined. Some projects may exist in each, and Claude Desktop shows you a list of those overlapping projects. To end up with a single entry per project, choose Merge into existing.